# The four dimensions of a guided brand review

When brand guidelines are configured, the `brand-review` skill in the Marketing plugin of Anthropic's `anthropics/knowledge-work-plugins` repository directs Claude to evaluate content along four dimensions: Voice and Tone, Terminology and Language, Messaging Pillars, and Style Guide Compliance.

Voice and Tone deals with how the writing sounds. The questions are whether the piece matches the voice attributes the brand has defined, whether its tone fits both the content type and the audience, and whether the voice shifts in ways that feel inconsistent. Claude is told to point to the specific sentences or phrases that deviate and to explain why each one does.

Terminology and Language narrows the focus to word choice. Preferred brand terms should be used correctly, and the review looks for any term or phrase on the brand's "avoid" list. It also weighs the level of jargon against the target audience and checks the capitalization and formatting of product names, feature names and branded terms.

Messaging Pillars concerns what the content says. A pillar is a key theme that the brand communicates consistently. Here the skill asks whether the piece aligns with the defined pillars or value propositions, whether its claims agree with approved messaging, and whether it reinforces or contradicts the brand's positioning.

Style Guide Compliance covers mechanics. Grammar and punctuation are checked against the style guide, with the Oxford comma and title case versus sentence case as examples. The same dimension includes formatting conventions for headers, lists and emphasis, the formatting of numbers and dates, and whether acronyms are defined on first use.